The monthly spend limit for Claude Tag (Claude in a team's Slack channels, on Team and Enterprise plans) caps how much of the organization's usage balance Claude Tag can use each month. Channel work counts against that balance and does not draw from individual seats. One kind of conversation falls outside the cap: one-to-one direct messages from members who have connected a Claude account run on each member's own claude.ai account. That exception is specific to members with a connected account.